**If one item in `initial_events` is bad, does Claude Managed Agents skip it and run the rest?**

No. Validation of `initial_events` is all-or-nothing, so every entry has to be valid. The field is an optional part of the CreateSession request (Managed Agents beta): it sends events at creation and starts the agent loop in that same call.

Two rules decide what passes. The list holds at most 50 events, and only `user.message` and `user.define_outcome` are accepted. `system.message` is not allowed there, and neither is any of the tool-result kinds, such as `user.custom_tool_result`. A valid request looks like this:

```json
{
  "agent": "agent_abc123",
  "environment_id": "env_abc123",
  "initial_events": [
    { "type": "user.message", "content": [{ "type": "text", "text": "Summarize the open bugs." }] }
  ]
}
```